**Reading the reason behind a skipped auto mode action**

To learn why auto mode's check failed in an interactive Claude Code session, open the transcript viewer with `Ctrl+O`. The full message is there, while the tool call itself carries only a dim summary row. Three messages can sit behind it: the classifier model being temporarily unavailable, the server giving no verdict, or, when the session isn't remote, text beginning `Auto mode could not evaluate`. The row reads `Not run · auto mode's check had no usable answer`. On versions older than v2.1.296, you saw a red error instead.